**Menus written for engineers, read by shop owners**

The owner of a small flower shop opens the settings of her ordering app to turn off late-night alerts. She cannot find the option, because it sits under a heading named after the technical mechanism that sends them.

Anthropic's frontend-design skill, in the claude-plugins-official repository, tells Claude to write interface copy from the end user's perspective. Things should be named in simple language by what users will understand, not by how the system is built. Its own example matches the florist's trouble: "A user manages notifications, not webhook config."

Following that guidance, the settings heading would read "notifications," the word the shop owner already has in mind. The engineering term describes the plumbing, and the label describes what the person wants to manage.